**Where an `elst_` ID comes from**

IDs that start with `elst_` identify Anthropic's eligibility lists for Enterprise Frontier Safeguards (EFS). A platform serving Claude through Amazon Bedrock needs the newest one when checking an end customer, and it follows the same check that Claude Platform uses. The response entries report `id`, `file.size_bytes` and `file.sha256`. In the Anthropic Python SDK, they come from the beta method `client.beta.user_profiles.eligibility_lists.list`:

```python
import anthropic

client = anthropic.Anthropic()

page = client.beta.user_profiles.eligibility_lists.list(
    policy="efs_edc_20261119",
    limit=1,
)

for version in page.data:
    print(version.id)
```